Each writer using a recipe-blogging app gets a personal bundle of style instructions for Claude, and the developer assumes that a bundle belongs only to the session that uploaded it. Then a cleanup script, running under a different API key, removes a writer's bundle without any error.

On Claude Platform these bundles are custom Agent Skills, which are uploaded folders of instructions, scripts and resources, and the deletion follows from how they are scoped. A custom Skill is available to the whole workspace it was uploaded to. It is not tied to an end user, a conversation or a session. Any API key with access to that workspace can read, use and delete every custom Skill in it. Skills that must stay apart belong in their own workspace, reached only with keys scoped to that workspace.